**client.files or client.beta.files for Managed Agents files?**

*Our TypeScript codebase already uploads with `client.files`. Do all of those calls have to move to the beta namespace now that we're using Claude Managed Agents?*

No. File upload and download also work on `client.files`, so the existing calls can stay.

The call that uses the beta namespace is the session-scoped list, and it does so only to pass a header. Filtering by `scope_id` (the session's ID) requires `managed-agents-2026-04-01`, which you supply through `betas`:

```ts
client.beta.files.list({
  scope_id: session.id,
  betas: ["managed-agents-2026-04-01"],
})
```

Choosing `client.beta.files` doesn't add that header on its own, so the `betas` argument has to be written out.